A librarian at a university press uploads an instruction folder for checking citations in Claude Cowork, finds that she can't use it and asks IT whether something broke. Her organization is on Claude Enterprise with **Plugin security scanning** turned on.

The folder is a custom Skill, and under Skill content scanning its usability depends on the scan. IT can match her symptom to one of these states:

- **Scan not completed:** the Skill is blocked from use.
- **Scan failed:** the Skill is blocked from use.
- **Passed with a warning:** the Skill stays usable behind a caution notice.

Since hers is unusable, the scan has either failed or not finished. If it failed, organization owners can allow some failed Skills, and so can members whose custom role can manage **Libraries**. That override covers only some failed Skills, so it may not apply to hers.